**One view of every Claude use case across a Claude Enterprise deployment**

A single view of every Claude use case and activity in an enterprise, paired with controls to govern it, is available to security and compliance teams from the agentic security and governance platform Geordie AI. The view combines two things: the coverage Geordie already had for the Claude suite (Claude Code and Claude Cowork among it), and the full Claude Enterprise deployment surface, reached through the Claude Compliance API. In Claude Enterprise, enabling that Anthropic API is reserved for the Primary Owner.